A chemistry study assistant uses its own stream parser to assemble Claude's replies. After the developer adds a live reasoning counter, the parser occasionally crashes while appending text to a block that has nowhere to put it.

The counter relies on the beta `thinking-token-count-2026-05-13` header, which adds `estimated_tokens` to `thinking_delta` events. Those events can also belong to a `redacted_thinking` block, which the Claude API can return when part of the reasoning is redacted for safety. Such a block holds encrypted data, has no text field, and arrives whole in `content_block_start`. Hand-written block assembly has to expect an estimate after it. In Python, with parsed JSON:

```python
if delta["type"] == "thinking_delta":
    total += delta.get("estimated_tokens") or 0
    if block["type"] == "thinking":
        block["thinking"] += delta["thinking"]
```

The estimate is counted, and the redacted block stays unchanged so it can be sent back.